Open rate, click-through rate (CTR) and click-to-open rate (CTOR) are three email metrics in the performance-report skill of Anthropic's knowledge-work-plugins marketing plugin. Open rate is unique opens / emails delivered, benchmarked at 15-30%, and reflects subject line and sender effectiveness. CTR is unique clicks / emails delivered, benchmarked at 2-5%, and reflects content relevance and call-to-action (CTA) effectiveness. CTOR is unique clicks / unique opens, benchmarked at 10-20%, and shows email content quality for those who opened.